At a manufacturing company, the research engineers tackle difficult design problems while most other employees draft emails and summarize reports. The workspace administrator wants the engineers to have the strongest Claude models without everyone else starting every chat on them.

Model controls in Claude Enterprise work at two levels, and both apply here. Entitlements determine which models a team can access. Defaults set which model a new conversation starts on. One setting governs what is available, and the other governs the starting point.

Anthropic's August 2026 guide to cost visibility and control in Claude describes an arrangement that fits: admins can entitle the teams doing the hardest work to the most capable models and default everyone else to Sonnet, which the guide lists for everyday work and analysis.